`client.organization.federation.rules` handles an organization's federation rules in the Anthropic Python SDK. A rule is made with `create(**params)`, which sends POST /v1/organizations/federation_rules. `retrieve(federation_rule_id)` sends GET /v1/organizations/federation_rules/{federation_rule_id}, and `update(federation_rule_id, **params)` sends POST to that ID path. All three return a `FederationRule`. `list(**params)` sends GET /v1/organizations/federation_rules and returns `SyncPageCursor[FederationRule]`. Below, `client` is the SDK client and `params` holds request parameters.

```python
rule = client.organization.federation.rules.create(**params)
rule = client.organization.federation.rules.retrieve(federation_rule_id)
rule = client.organization.federation.rules.update(federation_rule_id, **params)
page = client.organization.federation.rules.list(**params)
```